A paralegal opens Claude on a Tuesday morning to summarize a contract and can't get in. His firm uses Claude Enterprise, and today is the day Anthropic is converting its Standard and Premium seats to the single usage-based Claude Enterprise seat.

The outage is expected. The Claude Enterprise seat migration causes a disruption at the time of transition, and users may not be able to access Claude while Anthropic moves the organization to the new consumption model. Once the migration is complete, he should log out of Claude and log back in. Doing so refreshes the experience and ensures that legacy settings are not cached. The step applies to every employee in the organization, so the firm's Primary Owner and Owners need to log out and back in just as regular Users do.